An Agent Battle session depends on shared services: a leaderboard that receives each 5-minute run, a wiki MCP, a relay that participants' Minecraft bots connect to, and an admin panel. Deploying them is the facilitator's job rather than the participant's, although `setup.sh` starts a local instance in solo mode. Together these services form the shared event server, which Anthropic's `anthropics/cwc-workshops` repository keeps in the `event/` directory under `agent-battle/`.